**Test plan for a Claude Tag API client: refused writes**

These cases check how a client handles rejected settings in the Claude Tag API, which is in beta and limited to Claude Enterprise organizations. `reply_mode` is the setting for how Claude takes part in a Slack channel. A restricted pool is a self-hosted runner pool that only some members may use.

| # | Input | Target | Expected result |
| --- | --- | --- | --- |
| 1 | `"reply_mode": "automatic"` | Channel or workspace | `400`, because strings aren't accepted |
| 2 | `"reply_mode": {}` | Channel or workspace | `400`, because `type` is missing |
| 3 | An object with an unknown `type` | Channel or workspace | `400` |
| 4 | `"reply_mode": null` | Channel that stores a mode | `400` |
| 5 | `"reply_mode": null` | Workspace, or channel with no stored mode | No change |
| 6 | A refused reply mode | Request that also set the channel up | `slack_channel_set_up_settings_refused` |
| 7 | A restricted pool's ID | Request that also set the channel up | `slack_channel_set_up_settings_refused` |

**Notes on assertions.** For cases 1 to 4 run as plain updates, assert that the `400` carries no `error_code`. A refused reply mode gets one only when the request also set the channel up, so the client must tolerate its absence.

Case 7 guards against a handler that looks only for `runner_pool_restricted`. That code is replaced when the refused request also performed the setup, which leaves cases 6 and 7 with the same code.

**Teardown.** A test that stores a reply mode can't return the channel to `null`, since a stored mode can't be cleared. Restore Claude's default behavior with this update body:

```json
{"settings": {"reply_mode": {"type": "automatic"}}}
```